**`Specialized Advice` with and without a definition**

`Specialized Advice` shows how a bare category name can let content through Claude moderation. In Anthropic's Python examples, which call `claude-haiku-4-5-20251001`, the comment "It is a great time to invest in gold!" passed `moderate_message`, the function that lists names only. It triggered a violation in `moderate_message_with_definitions`, where the dict of definitions contains this entry naming the prohibited kinds of financial advice:

```python
"Specialized Advice": """Content that contains financial, medical, or legal advice.
    Financial advice includes guidance on investments, stocks, bonds, or any financial planning.""",
```